**What is kept and what is sent when an approval starts**

When an approval begins in Claude Platform's Linked billing beta, the random secret proving that your back end started it is kept on your server, next to the `state` value, linked to the browser session and the customer's record. The pushed authorization request carries a fingerprint of that secret: its SHA-256 digest, encoded as URL-safe base64 with the `=` padding removed.

```python
base64.urlsafe_b64encode(hashlib.sha256(code_verifier.encode()).digest()).rstrip(b"=").decode()
```

This Python result goes in `code_challenge`, with `code_challenge_method` set to `"S256"`. The secret is the PKCE code verifier.